A missing `artifacts` entry does not mean that a report's text is unavailable from the Claude Compliance API (Claude Enterprise only). Check the `content` of the same message in the `chat_messages` array from Get chat messages, since the text is placed there when the report isn't listed as an artifact. This behavior applies to reports produced by Claude's Research feature.